A Claude Console session on Claude Platform on AWS covers the whole organization. API access to a workspace on that platform is governed by identity and access management (IAM) policies that name the workspace's Amazon Resource Name (ARN), but some Console pages bypass IAM checks. A policy that limits a principal's API calls to one workspace therefore isn't checked on every page of the Console.